Marek looks after laptops at a logistics firm that runs Claude Desktop as a third-party (3P) deployment. His onboarding routine had new staff add connectors from extension files kept on a shared drive, and after a late-June update that step no longer worked.

The cause was Claude Desktop v1.15200.0, released on 2026-06-23. On 3P deployments, that release removed support for installing connector extensions from local `.mcpb` and `.dxt` files. Both file types were affected, so swapping one for the other doesn't restore the step.

Marek also wondered whether the update forced him to rewrite the firm's bootstrap response. It did not. The same release published the v2 bootstrap-response JSON schema for 3P deployments, which uses a nested format, and the v1 flat schema remained supported. He could keep the flat response or move to the nested one.